Claude in Chrome, the browser extension that lets Claude read, click, and navigate websites, is available on paid plans: Pro, Max, Ultra, Team, and Enterprise. Subscribers on those plans can use it in the Chrome side panel, in Claude Cowork, and in Claude Code. For model selection, the extension is available on all public Claude models.